One question separates two statuses of an activated customer-owned bucket in the Enterprise Frontier Safeguards beta: is any workspace set to use it? An activated bucket that no workspace uses is **Ready** in the Claude Console, or `available` in the Admin API's `status.type` field for Amazon S3. A single workspace set to use the bucket is enough for the other status, which the API names `active` and the Console names **Active**.